A Model Context Protocol (MCP) tool that returns a list as its structured data can describe that list directly, with an array at the top level of its schema, once client and server have negotiated the `2026-07-28` revision. Client code that validates results should therefore not assume the described value is an object. The field carrying this description is the tool's `outputSchema`, and any JSON Schema is allowed at its root.